# Review: a proposed change to the console's Claude Code JSON

The JSON below was proposed for **Organization settings > Products > Claude Code** in the Enterprise Admin Console. The organization also delivers plugins through Claude Desktop.

```json
{
  "deniedModels": ["claude-opus-4-6"],
  "allowManagedHooksOnly": true,
  "disableSideloadFlags": true
}
```

**Placement: approved.** This page takes an object in the `managed-settings.json` format and exists for restrictions that lack a console field, such as blocked models or deny rules. It takes effect through **Save changes**.

**`allowManagedHooksOnly`: needs follow-up.** From Claude Desktop 19.56994.0, this JSON's restrictions apply in Code sessions. There, this setting also switches off the hooks of plugins delivered through Claude Desktop, and `disableAllHooks` would do the same. To keep a plugin's hook under `allowManagedHooksOnly`, add that hook to the JSON.

**`disableSideloadFlags`: confirm the intent.** With `true`, Code sessions start without the plugins delivered through Claude Desktop, which stops their hooks too.

**Plan to add allow rules and a default model: rejected.** The JSON accepts only a fixed list of settings, and the warning under the editor names those that Claude Code ignores. Allow rules and the default permission mode don't apply. No setting here can choose a model, choose a provider, or sign in. Apart from `hooks` and `statusLine`, none can run a command or grant a permission.

**Plan to add `BASH_MAX_TIMEOUT_MS` to `env` for SSH users: won't work.** Timeouts, size limits, and feature switches such as `CLAUDE_CODE_DISABLE_BACKGROUND_TASKS` apply in Claude Desktop 20.24353.0 or later only to Code sessions outside SSH and WSL. Claude Desktop's SSH and WSL sessions follow just the **Desktop 3P** fields and, from that version, some `env` variables.